The executor claim name test verifies that a Keycloak realm enforces the claim it requires on workload authorization grants from a self-hosted Claude Managed Agents deployment. The `jwt-claim-enforcer` executor in the client profile normally names `platform`. Replace that name with one that grants lack, such as `platform_test`, and have the test agent call a tool. An `answer` of `invalid_request` must appear in the session's deployment log. Restore `platform` afterward and confirm that the same call works.